Marcus teaches a night course on systems programming and wants to show his class a Zoom bot compiling and launching live. The SDK files are in place and the settings file is filled in, so he only needs the commands and the name of the program they produce.

The Linux Meeting SDK guide in the Zoom plugin for Claude builds its demo with CMake and make:

```bash
cd demo
cmake -B build
cd build
make
cd ../bin
./meetingSDKDemo
```

The order of folders matters. `cmake -B build` runs from the `demo` folder, which holds `CMakeLists.txt`. `make` then runs inside `build`. The finished program, `meetingSDKDemo`, is started from the `bin` folder, reached with `cd ../bin`. Building and running is the fourth and last quick-start step, after downloading the SDK, setting up the project structure and creating `config.txt`.